**Whose account ID goes in the EFS storage policies on Amazon Bedrock**

The platform's AWS account ID is the one that belongs in the policies for Enterprise Frontier Safeguards (EFS) storage. An end customer who holds its own S3 bucket and KMS key still enters the ID of the platform that serves it Claude through Amazon Bedrock, and leaves its own ID out of this setting. Both the bucket policy and the key policy carry the platform's ID, under the name `aws:SourceAccount`.